Intervening rights under §252 and the recapture rule are two extra issues that Claude is told to flag for one kind of patent during a freedom-to-operate triage. They attach to reissue patents, whose numbers begin with `RE`. Apart from those added flags, a reissue is treated as a utility patent. This handling is set out in `fto-triage`, a skill in the ip-legal plugin that Anthropic publishes in its claude-for-legal repository.